Handling Claude API failures by type in Java means naming an exception class in a `catch` clause. The Anthropic Java SDK defines typed exceptions that fit this use, among them `RateLimitException`, `NotFoundException` and `AnthropicServiceException`. To make those names resolve, import them from `com.anthropic.errors`.

```java
import com.anthropic.errors.RateLimitException;

// inside a method
try {
    // Claude API call
} catch (RateLimitException e) {
    // handle the rate limit error
}
```